Suppose an Owner opens an existing MCP tunnel in claude.ai and sees a **Beta** badge or **Beta token** on its page. That marking, like a missing **Connect tokens** section, means the tunnel comes from the research preview. Such tunnels have a dedicated upgrade procedure, titled "Upgrading from research preview", and it should be read before anyone begins setting up an MCP tunnel in Claude Enterprise with Docker Compose.